Two colleagues are comparing drafts. One runs a study within the NIH Intramural Research Program and covered participant consent in a single sentence. The other, whose study is not part of that program, asks whether she can do the same.

She cannot. The NIH/FDA clinical protocol template in the clinical-trial-protocol skill of Anthropic's anthropics/healthcare GitHub repository allows the shortcut "For NIH Intramural Research Program studies only." For those studies, a statement referencing compliance with NIH Human Research Protections Program policies and procedures is adequate for Subsection 10.1.1, Informed Consent Process. Her colleague's short statement therefore fits the template. Because her own trial is outside the Intramural Research Program, she describes the procedures for obtaining and documenting informed consent under the subheadings of 10.1.1.